Rejecting a FHIR Encounter because it lacks `subject` or `period` is a common validation error, since both fields have cardinality 0..1 and are therefore optional. The way to avoid it is to look at the first number of a field's cardinality: `0..1` and `0..*` mean the field may be absent, and only `1..1` or `1..*` make it mandatory. Anthropic's fhir-developer-skill, in the Claude for Healthcare plugin of the anthropics/healthcare repository, sets out this rule.